**CLI sign-in and Workload Identity Federation in the ZDR eligibility check**

CLI sign-in and Workload Identity Federation tokens are the two credential options when you check which of your customers ("end customers") are eligible for zero data retention (ZDR) on Claude Platform. CLI sign-in is for work on your own machine. A Workload Identity Federation token is for a workload and must carry the `workspace:developer` scope. In either case the credential needs the developer role or higher.